A longtime developer of a billing system knows from memory which values can be null and which component owns which object. The old language never made her write any of it down, and the new one demands it. The Claude Code Migration Kit collects this knowledge in the gap inventory, built in Step 1 with `prompts/02` and `templates/inventory.tsv`.

The inventory is one flat table of every site where the target language demands something that the old language let programmers keep in their heads: ownership, lifetimes, nullability and interface contracts. She asks who is expected to read such a table from start to finish, and the answer is nobody. Implementers, the agents that translate each unit, grep it.